**A brewery dashboard on the office network**

The batch-notes dashboard at a craft brewery is used by six employees. Its developer wants a button that asks Claude to tidy up tasting notes, and he plans to put the API key in the page's JavaScript because customers never see the tool.

The call to the Claude API belongs on the brewery's own back end, and a tool being internal does not change that. Anyone who can open the dashboard can copy a credential from its code. That person can then use the credential for anything it allows, which may be far more than tidying notes.

The button should send the notes to the brewery's server, where the Anthropic TypeScript SDK (`@anthropic-ai/sdk`) holds the key and calls Claude. Node.js 20 LTS or later is a supported runtime.

```typescript
const client = new Anthropic({
  apiKey: process.env["ANTHROPIC_API_KEY"]
});
```